# Cost review of a Claude API support chatbot

The pull request under review builds each Claude API request from a fixed system prompt, the full product handbook, six small tool definitions and whatever text the customer pastes in. The author proposed three changes: tool search, the Batch API, and moving the handbook out of the prompt.

**Comment 1: caching is missing (please add).** The system prompt and tools are identical on every call and are billed again each time. Turn on automatic prompt caching as the starting point. Since many unrelated customer conversations share this prefix, follow with an explicit breakpoint on the static part. The same step is also warranted whenever layers of a prefix change at different rates.

**Comment 2: tool search (declined).** Tool search with `defer_loading` pays off for numerous or heavy schemas. These six total well under the threshold of roughly 10K schema tokens, and below that level the search step is only overhead.

**Comment 3: Batch API (declined for chat).** Batching suits work where no one is waiting, and here a customer is. An offline job such as tagging yesterday's transcripts would qualify. If that job used a tool loop, it could be flattened into one request by pre-fetching the inputs, provided that flattening leaves the model's reasoning unchanged.

**Comment 4: handbook behind a tool or skill (approved, pending eval).** A typical question touches one chapter, so the move fits. It would not fit if most calls needed most of the handbook. Watch the eval for misses on questions that hinge on rules the model now has to look up, and revert if they appear.

**Comment 5: pasted text has no bound (please fix).** Add token counting as a gate at ingestion.

Submit each accepted change as its own diff, so that its effect can be attributed and reverted cleanly.